Before any other skill in the commercial-legal plugin from Anthropic's anthropics/claude-for-legal repository starts work, it reads one document: the team's living practice profile, which serves as the plugin config. That file sits at `~/.claude/plugins/config/claude-for-legal/commercial-legal/CLAUDE.md` and keeps the lawyer's own phrasing wherever that is possible. It is produced by the cold-start-interview skill, which has Claude make any missing parent directories when saving it.